**Procurement brief: Claude Haiku 5.5 against three alternatives**

*Question from purchasing:* what does paying more for a Claude model buy, and where can Claude Haiku 5.5 be obtained?

*Capacity is not the difference.* Claude Haiku 5.5, Claude Sonnet 5.6, Claude Opus 5.6, and Claude Fable 5.2 each offer a 1M token context window and 128K max output.

*Price varies widely.* Base rates per million input / output tokens start from $0.10 / $0.50 for Claude Haiku 5.5, then climb to $2 / $10 for Claude Sonnet 5.6, $4 / $20 for Claude Opus 5.6, and $8 / $40 for Claude Fable 5.2.

*Speed favors the cheaper end.* Claude Haiku 5.5 is rated Fastest, Claude Sonnet 5.6 Fast, and both Claude Opus 5.6 and Claude Fable 5.2 Moderate. These labels rank the current lineup against itself. Real response time still shifts with prompt length, output length, and thinking effort.

*Recency does not track price.* The reliable knowledge cutoff is the date through which a model's knowledge is most extensive and reliable. It is October 2026 for Claude Sonnet 5.6 and Claude Opus 5.6, and June 2026 for both the most expensive option, Claude Fable 5.2, and the least expensive, Claude Haiku 5.5. The training data cutoff of Claude Haiku 5.5 is also June 2026.

*Channels.* The ID `claude-haiku-5-5` serves the Claude API, Microsoft Foundry, Claude Platform on AWS, and Claude Models on Google Cloud in both its Google managed and Anthropic managed forms. Amazon Bedrock needs a prefix: `anthropic.claude-haiku-5-5`, or `global.anthropic.claude-haiku-5-5` for Amazon Bedrock (bedrock-runtime).